**Before I hand-roll a fake HTTP server for our Claude integration tests in Rust: does the SDK ship a stub of its own?**

Yes. The `test-util` Cargo feature of the Anthropic Rust SDK (in beta) adds a mock client, `MockHttpClient`. Enable it with `cargo add anthropic --features test-util`. You queue responses on the mock, make calls through `api.client()`, and then inspect the requests that it recorded:

```rust
use anthropic::{
    transport::mock::MockHttpClient,
    types::messages::{Message, MessageCreateParams, MessageParam, Model},
};

#[tokio::main]
async fn main() -> anthropic::Result<()> {
    let api = MockHttpClient::new();
    api.push_message(Message::mock("Paris"));

    let params = MessageCreateParams::builder()
        .model(Model::ClaudeOpus5_6)
        .max_tokens(256)
        .messages([MessageParam::user("Capital of France?")])
        .build();
    let message = api.client().messages().create(params).await?;

    assert_eq!(message.text(), "Paris");
    assert_eq!(api.last_request().json()["max_tokens"], 256);
    Ok(())
}
```

The first assertion checks the queued reply, and the second checks what your code sent.